**Q: We're on Enterprise, and my first `/design-sync` says it can't publish. Version is current and the session is local. Is there an admin switch?**

There is, and on Enterprise it's off by default. Creating a first Design System artifact, the claude.ai copy of your React components, with Claude Code's `/design-sync` on a Team or Enterprise plan requires **Design systems** to be turned on under **Organization settings > Artifacts** (claude.ai/admin-settings/artifacts).

If your organization uses custom roles, you also need the **Design systems** capability. Ask an Owner for either the setting or the capability. Once it's granted, start a new Claude Code session and run `/design-sync` again.